Two researchers in a lab compare notes on a Linux machine. Both asked Claude Code to read `/net/fileserver/notes.txt`. For Amara the read was denied with no question asked; for Lin it went through without any prompt.

Their permission modes explain the difference. A `/net` automount path, like a UNC path on Windows, is a network path: one that can reach another computer. Reads from such paths by Claude's file-reading tools (Read, Grep, Glob) get their own permission check in Claude Code, which normally shows a prompt.

Amara was in `dontAsk` mode, where Claude Code denies the network read instead of prompting. Lin was in `bypassPermissions` mode, where the read can run without this prompt. The read can also run unprompted in plan mode, provided the session is an interactive terminal session with bypass permissions available.